**Q: Which type covers every kind of event in a Managed Agents session on Amazon Bedrock, and what tells me which kind I'm holding?**

`BetaManagedAgentsBedrockSessionEvent` is the union type for all event types in a session in the beta Managed Agents API on Amazon Bedrock. Its variants include `BetaManagedAgentsBedrockUserMessageEvent`, `BetaManagedAgentsBedrockUserInterruptEvent` and `BetaManagedAgentsBedrockUserToolConfirmationEvent`, plus 34 more.

The kind of event is given by its `type`, which is described by `BetaManagedAgentsBedrockSessionEventType`. That type's values include `user.message`, `user.interrupt` and `user.tool_confirmation`, plus 33 more. The two names are easy to confuse: the first is the union of the events themselves, and the second is the set of strings that an event's `type` can take.